**Do I have to claim the Agent SDK credit every month?**

*Should I set a recurring reminder to claim my Claude plan's Agent SDK credit? I'm forgetful and don't want to miss a month.*

There's no need for a recurring reminder. Claiming the credit is a one-time opt-in that you complete through your Claude account. After you've done it once, the credit refreshes automatically each billing cycle with no further action from you. The first claim is still yours to make, and on Team and Enterprise plans each eligible user claims their own. The credit covers Claude Agent SDK usage and the non-interactive `claude -p` command, and it's available to eligible Pro, Max, Team, and Enterprise users starting June 15, 2026.